**How much request code changes between global and US routing in Rust, PHP and Ruby?**

One string changes. A message sent to Claude Opus 4.6 through Bedrock's `bedrock-runtime` endpoint keeps its token limit and messages whichever way it is routed, and the Anthropic SDKs for all three languages read the route from the model ID. In Rust:

```rust
let model = "us.anthropic.claude-opus-4-6-v1"; // US regional endpoint (CRIS)
// let model = "global.anthropic.claude-opus-4-6-v1"; // global cross-region inference
```

US routing uses `us.anthropic.claude-opus-4-6-v1` with a region such as `us-west-2`, and global routing uses `global.anthropic.claude-opus-4-6-v1`. Claude Opus 4.6 does not accept `2026-10-21`, the newest SDK's default API version, on Bedrock and may answer with a 400.